A release manager named Yusuf is puzzled by inconsistent merge gates. After Claude pushes a fix, the approval check passes on one pull request and fails on another, and neither fix was reviewed.

His organization turned on **Skip reviews of Steward's own pushes**, so Code Review skips pushes from PR Steward, the Claude feature that commits those fixes. A condition in its Claude Approvals policy also uses Code Review's result. Approvals can respond to a skipped review in several ways.

It can, for example, count an earlier review's result, such as one that the policy's `reuse` key keeps, and the **Claude Approvals** check can then pass on commits that Code Review skipped. It can start a billed review itself. It can also fail the **Claude Approvals** check. On the failing pull request, Yusuf comments `@claude review` to give the policy a new result.